# Decision guide: what kind of Claude API key is this?

The Claude API describes a key with an `APIKey` object, which the Disable API Key endpoint returns. Choose the field to read according to the question you have.

**Does the key act as someone?** Check `key_type`. The values `"user"` and `"service_account"` mean the key acts as the user or service account given in `principal`, the field that names the key's identity. The values `"legacy_workspace"` and `"legacy_admin"` mark keys that have no `principal`.

**Is it an Admin API key?** It is when `key_type` equals `"legacy_admin"`. Such a key has neither a Workspace nor a principal. Do not decide this from `scope` alone: `{"type": "organization"}` says that the key has no Workspace, and a principal-bound key can have that scope just as an Admin API key can. No other kind of key can have it.

**Which Workspace holds the key?** Read `scope`. When its `type` is `"workspace"`, the key belongs to one Workspace and the value has this form:

```json
{"type": "workspace", "workspace_id": "wrkspc_..."}
```

The organization's default Workspace needs no special handling, because `workspace_id` contains its real ID like any other. A `"legacy_workspace"` key is one that has a Workspace but no principal.

**Who made the key?** Use `created_by`, which gives an `id` and a `type` of either `"user"` or `"service_account"`. Be ready for a missing answer. The field is `null` whenever the creator was not recorded, which is the case for legacy keys, workload-identity-federated keys and system-created keys.